**A plugin reload in Claude Code asks for `--force`**

Deep into a long debugging conversation, a site reliability engineer installs a plugin that brings its own MCP server. The reload doesn't print the usual counts. It shows this:

```text
This reload changes MCP tools (...) — your next message will re-read the whole conversation instead of using the cache. Run /reload-plugins --force to apply.
```

Claude Code prints this when a reload would add or remove a plugin MCP server, or the `LSP` tool, because that change invalidates the prompt cache. For the LSP case, the line begins `This reload adds the LSP tool` or `This reload removes the LSP tool`.

He has two options. Running `/reload-plugins --force` activates the plugin anyway, and his next message re-reads the whole conversation without the cache. Starting a new session is the alternative.